Discussion questions for a book-club app had been written by Claude Opus 3 since the app's first version. In early July 2025 the founder was drawing up the roadmap and needed to know whether the model choice still held, and which newer models could think through a tangled plot before answering.

Two announcements settled it. On May 22, 2025, Anthropic launched Claude Opus 4 and Claude Sonnet 4, its latest models at that time, both with extended thinking capabilities. On June 30, 2025, Anthropic announced the deprecation of Claude Opus 3. The founder therefore had a reason to schedule a migration and two newer models to evaluate on the app's reading lists. One default mattered for that test: extended thinking in Claude 4 models returned a summary of the full thinking process.